**Q: Okay, the install finished! But now I'm staring at my screen with no idea what comes next. How do I actually open Claude Code?**

Open a terminal in the project you want to work on, then type one word:

```bash
claude
```

Claude Code responds by opening an interactive session right there in your terminal. The order matters: go to the project's directory first, and launch `claude` from there.

If the shell answers with `command not found` or `not recognized` for `claude`, your PATH needs checking. For a guided walkthrough of a first session, the Claude Code quickstart takes you through it.